**When we installed self-hosted Claude Managed Agents we used two values files and a couple of `--set` flags. I'm only editing one file now. Helm remembers the rest, doesn't it?**

Don't count on that. Helm can drop any values file or `--set` value that you leave off the command. Each time you apply a settings change, supply the complete set that your servers currently run with: both files and all of the flags, including the ones you didn't touch.

The base command, run from the top directory of the installed release's archive, is:

```bash
helm upgrade cma-server kubernetes/server/chart --namespace cma-server --wait
```

Be careful if `image.tag` or `image.reference` is among those values. Without either one, the chart deploys its own release's image, which is also why you shouldn't use a newer archive for a settings change.